A Claude API request can cost more than its input and output tokens suggest when Claude searched the web or ran code in Anthropic's sandboxed container. Each search performed is billed in addition to tokens, and running code has usage-based charges of its own. The features behind those fees are two server tools, run by Anthropic and not by the application: web search (`web_search`) and code execution (`code_execution`).